Content written to brand guidelines should read naturally and should not seem mechanically assembled. Reaching that result means handling the guidelines as principles instead of working through them as a checklist. When strict rule-following wins out over the natural flow of the writing, the outcome is a mistake that Tribe AI flags as rigid enforcement in the brand-voice-enforcement skill of its Brand Voice plugin for Claude Cowork.